**Briefing: preferred phrasings in the ib-check-deck skill**

*What the file is.* In Anthropic's GitHub repository anthropics/financial-services, the pitch-agent plugin has a skill called ib-check-deck. Its IB Terminology Reference, stored as `references/ib-terminology.md`, deals with the language of investment banking (IB) materials. Along with casual-to-professional word replacements and language patterns to avoid, it sets out nine preferred phrasing patterns, three in each of three groups.

*Growth narratives.* The preferred lines are "Demonstrated track record of X% revenue CAGR" (CAGR meaning compound annual growth rate), "Consistent margin expansion over [period]" and "Proven ability to generate organic growth". The last of these has no placeholder.

*Market position.* A company's standing is expressed as "#X player in [specific segment]", "Leading provider of [specific offering]" or "Differentiated positioning through [specific attribute]".

*Strategic rationale.* The case for a deal is introduced with "Compelling strategic fit driven by..." or "Attractive value creation opportunity through...", or is stated as "Synergy potential of $Xm from [specific sources]".

*Reading the placeholders.* X marks a number: a percentage in the first growth template, a rank in the first market template and a dollar amount in the synergy template. Square brackets mark a detail to be named, such as a period, a segment, an offering, an attribute or the sources of synergy.

*Related replacements.* The table of replacements also points toward figures when a draft uses casual words for size. "Huge" can be changed to "significant" or quantified, and "tons of" can be changed to "substantial" or quantified. For "a bunch of", the listed alternatives are the words "multiple" and "numerous".